A sales operations lead notices that reps paste CRM exports into Claude by hand, and one rep prepped for a contact who had changed roles weeks earlier. For call prep in Claude Cowork, Claude is more powerful working directly with the team's systems, so each rep adds a connector for every tool Claude should use. The call prep setup lists three: Salesforce, Google Drive and Apollo. Apollo is optional; it surfaces recent intent signals and contact changes so the prep sheet is current, which addresses the stale-contact problem. Adding each one means choosing Connect for that tool. The user controls the permissions and access, deciding which tools Claude works with when it builds the sheet.